`betas` is an optional List of String argument on the `anthropic_beta_environment` data source in the Anthropic Terraform provider (public beta). Its entries are values to send in the `anthropic-beta` header. They do not replace anything: `managed-agents-2026-04-01` is always sent, the `betas` set on the provider are sent as well, and the data source's list is added to both.

```text
anthropic-beta header values:
  managed-agents-2026-04-01   (always sent)
  the provider's betas
  the data source's betas
```